**Questions and answers: compliance and SQL checks in the Opsera DevSecOps plugin**

**Where do these checks fit in the plugin?**
Compliance auditing and SQL security are two of the four core analysis tools in Opsera DevSecOps, a plugin in the Claude plugin marketplace. Architecture analysis and security scanning are the other two. The plugin's listing says that every tool returns detailed findings with severity ratings and actionable remediation steps.

**Which frameworks can a codebase be audited against?**
The `/compliance-audit` command assesses alignment with SOC2, HIPAA, PCI-DSS or ISO 27001. The listing describes the auditing as evidence-based.

**What does a compliance audit produce?**
The tool maps the codebase against the regulatory frameworks and produces remediation roadmaps.

**What does the SQL tool look for?**
Running `/sql-security` detects SQL injection risks and PII exposure. SQL injection is an attack in which untrusted input alters a database query, and PII means personally identifiable information. The tool also discovers privilege escalation risks, in which someone could gain more access than intended.

**Does the SQL tool help with repairs?**
It offers AI-powered auto-fix suggestions.

**Are slash commands the only way to start an analysis?**
They are not, because the plugin can also be used through natural-language requests. The listing suggests two to try: "audit this repo for HIPAA compliance" and "analyze the architecture of this project for risks". The first concerns compliance with one named framework, and the second concerns risks in the project's architecture.